**Q: I want Claude Desktop updates to hold off for a week, so I'll set `autoUpdaterEnforcementHours` to 168. Is that right?**

That won't work, for two reasons. First, `autoUpdaterEnforcementHours` accepts only 1 to 72 hours, and values above 72 are rejected. The key exists to shorten the enforcement window, which is the 72 hours after a download at the end of which Claude Desktop restarts itself to install an update that is still pending. Second, the key doesn't delay an update at all. An update usually installs sooner than the window ends, once there have been 10 minutes with no Claude window in use and no task running.

To receive releases later, set `releaseChannel` to `staggered` instead. That key has no effect on Linux or on Microsoft Store installs.